**Q: I cloned a project that has a `.mcp.json` file, but one of its servers isn't active in Claude Code. I may have rejected it by accident, or never approved it. Where can I check?**

Open the `/mcp` command in your session:

```
/mcp
```

Claude Code 2.1.352 (December 17, 2026) improved `/mcp` to list the servers from a project's `.mcp.json` that are pending approval or were rejected. Both of your guesses are covered: a server that you never approved is listed as pending approval, and one that you turned down is listed as rejected. For each such server, `/mcp` also says what to do about it.